# Reference: the settings of /math-proof:siege

The siege skill of the math-proof plugin for Claude Code attacks one hard mathematics problem in rounds. Each round, a judge sub-agent writes self-contained questions, called queries, for worker sub-agents to answer. Seven numeric settings shape the run, and the invoking message can override any of them by name.

| Setting | Default |
|---|---|
| ESC_ROUND | 4 |
| WAVE | 4 |
| WAVE_DEEP | 10 |
| MAX_ROUNDS | 14 |
| MIN_ROUNDS | 4 |
| REFINE_STEPS | 2 |
| MAX_COMMIT | 9 |

**Query caps.** WAVE limits how many queries a round may hold in the rounds before ESC_ROUND, the escalation round. WAVE_DEEP is the limit from ESC_ROUND onward. With the defaults, that means at most 4 queries per round early and at most 10 per round later.

**Proof tail.** The proof tail is the work done after the rounds end, and it comes in a FULL and a SHORT form. REFINE_STEPS and MAX_COMMIT both apply to the FULL tail. A run whose final goal was certified during the rounds takes the SHORT tail.

**Accepted names.** Together with DIR, the run directory, these seven make eight names in all. An override goes at the start of the message, before the problem:

```
/math-proof:siege MAX_ROUNDS=8 WAVE_DEEP=6 <problem statement>
```

A leading token with a whole-number value and a name of two or more capitals and underscores that matches none of the eight is rejected. Claude is told to name the accepted settings, mention that the problem can be passed as a file path if the token belongs to it, and stop without creating anything.